**Q: A state Medicaid policy fetch just failed in the anthropics/healthcare fraud-detection skill. First move?**

Open the `index` URL from that state's config, `state-policy/<st>.json`, in Chrome. The skill's REFERENCE-DATA.md says the index URL usually still resolves. The tools it names for this are `mcp__claude-in-chrome__navigate` and `get_page_text`. Check the config's `siteArchitecture` field too, because it tells you what kind of site to expect, such as a postback portal or HTML-only rule chapters. After you locate the documents, edit `state-policy/<st>.json` in place: write the new `docs[].url` and bump `lastVerified`.